Computer use with `computer_toolset_20260801` on the Claude API follows four steps, shown here for `claude-opus-5-6`:

1. The application sends the toolset and a user prompt.
2. The model returns member tool calls (single actions such as `screenshot` or `left_click`) if acting on the desktop helps.
3. The application runs the calls in order and returns the results.
4. The model analyzes those results, then either requests more actions or finishes the task with a text response.

The repetition of steps 3 and 4 without user input is the "agent loop".